`source = "anthropics/anthropic"` tells Terraform which provider supplies Anthropic's resources and data sources. The line goes in the `required_providers` block, and each module that uses the Anthropic Terraform provider's resources or data sources needs it in a block of its own.

```hcl
source = "anthropics/anthropic"
```

If a module omits it, Terraform searches for `hashicorp/anthropic` instead, and `terraform init` fails.